Setting a model name that has no constant in your Anthropic Java SDK version does not require writing `Model.of(...)` by hand. The two lines below are equivalent, with `"some-new-model"` standing in for a newly released Claude model:

```java
MessageCreateParams.builder().model(Model.of("some-new-model"));
MessageCreateParams.builder().model("some-new-model");
```

The shorter form works because `.model()` has a `String` overload that invokes `of(...)` internally. Such overloads are often, though not always, present on builder methods that accept the SDK's enum-like types.